**Building a route table for a thin Claude Managed Agents HTTP wrapper**

A team that calls Claude Managed Agents (beta) without an SDK can start from a table of routes. Each request carries `anthropic-version` (for example `2026-10-21`), an API key in `x-api-key` or as `Authorization: Bearer <key>`, and `anthropic-beta: managed-agents-2026-04-01`. This Python dictionary covers reading and retiring agents (saved configurations) and sessions:

```python
ROUTES = {
    "ListAgents":        ("GET",    "/v1/agents"),
    "GetAgent":          ("GET",    "/v1/agents/{agent_id}"),
    "ListAgentVersions": ("GET",    "/v1/agents/{agent_id}/versions"),
    "ArchiveAgent":      ("POST",   "/v1/agents/{agent_id}/archive"),
    "ListSessions":      ("GET",    "/v1/sessions"),
    "GetSession":        ("GET",    "/v1/sessions/{session_id}"),
    "ArchiveSession":    ("POST",   "/v1/sessions/{session_id}/archive"),
    "DeleteSession":     ("DELETE", "/v1/sessions/{session_id}"),
    "ListEvents":        ("GET",    "/v1/sessions/{session_id}/events"),
    "StreamEvents":      ("GET",    "/v1/sessions/{session_id}/events/stream"),
}
```

The first three rows are the agent reads: a listing of agents, the details of a single agent, and that agent's versions.

ListSessions and ListEvents are both paginated, so the wrapper must not treat one response as the full list. GetSession returns the details of a single session.

The table has no `DELETE` row for agents because that endpoint does not exist. Agents and sessions both archive with a `POST` to `/archive`, and ArchiveAgent is permanent, so it deserves a confirmation flag in the wrapper. Deletion is available for sessions only.

StreamEvents responds over SSE (server-sent events) and needs its own handler. Give that handler an optional argument for the `event_deltas[]` query parameter, which accepts `agent.message` and `agent.thinking`. Callers that pass it receive the live-preview events `event_start` and `event_delta`. Callers that leave it out do not see those events.